**A dangling thermostat call in a refused reply**

A smart-home agent on claude-sonnet-5-6 is refused just after it writes a sentence and requests a thermostat tool that the app never ran. The developer wants another model to carry on.

Fallback credit, a Claude Platform beta, allows this when the refusal's token can continue the response. In that case `content` holds only the model's output, and the reason for the refusal is in `stop_details.explanation`. Edit `content` in this order before sending it back:

1. Drop each client `tool_use` block without a `tool_result`, such as the thermostat call.
2. Drop any `fallback` block left by an earlier server-side fallback. To keep it, send a `server-side-fallback` beta, which the block needs.
3. If the last block is `text`, strip its trailing whitespace.

Here step 1 leaves the sentence as the last block, so step 3 applies to it.